After prompt injection reaches a Claude agent through tool output, three things need attention: actions, reasoning and the text itself. For actions, review every tool call made after the injection and reverse the ones that should not stand. For reasoning, delete all later `thinking` and `redacted_thinking` blocks; `prefix_mismatch_behavior: "drop_block"` would leave them in the stored history. For the text, overwrite it with a brief note rather than cutting out its container, because the matching `tool_use` requires an answer. That container, kept with its new content, is the `tool_result` block.